Beta or not is the question to answer before creating an accumulator for a Claude API stream in PHP. An accumulator is the Anthropic PHP SDK object that gathers stream events into the final message, and the SDK offers a static constructor for each endpoint. A request streamed through `$client->beta->messages` calls for `MessageAccumulator::forBetaMessages()`, while a request streamed through the regular `$client->messages` calls for `MessageAccumulator::forMessages()`.